`Invoke-RestMethod` is the PowerShell command for testing a Claude Code LLM gateway, the proxy an organization runs in front of the model provider. It sends a one-token request using values from the shell's environment variables, which must be set beforehand.

```powershell
Invoke-RestMethod -Method Post -Uri "$env:ANTHROPIC_BASE_URL/v1/messages" `
  -Headers @{ "Authorization" = "Bearer $env:ANTHROPIC_AUTH_TOKEN"; "anthropic-version" = "2023-06-01" } `
  -ContentType "application/json" `
  -Body '{"model": "claude-sonnet-4-6", "max_tokens": 1, "messages": [{"role": "user", "content": "."}]}'
```

If the gateway expects keys in the `x-api-key` header, swap the `"Authorization"` hashtable entry for `"x-api-key" = "$env:ANTHROPIC_API_KEY"`.